"The model stages; a person or a policy applies" is a safety rule in Anthropic's "A guide to the anatomy of effective commerce agents" (September 2, 2026). It means no model tool call moves money or changes the business. Order placement, payments, refunds, price changes, and campaign launches all end in an action controlled by the harness, the code around the model, rather than by the model. On the consumer side the rule is structural: the checkout tool renders the cart with a button to place the order, and the backend interface the agent calls has no charge method at all.